Voice mode in the Claude apps supports talking with Claude in many languages. It is the feature that lets a person speak prompts and hear Claude's responses as speech, in place of typing and reading. Voice mode is in beta, and users on Free, Pro, Max, Team, and Enterprise plans can use it on Claude Mobile (iOS and Android), Claude Desktop, and the web.